Each regular turn in Anthropic's Python loop for the Claude API allows 8192 output tokens and stores the complete `response.content` in a typed history list:

```python
from anthropic.types.beta import BetaMessageParam

history: list[BetaMessageParam] = []
history.append({"role": "user", "content": question})
response = client.beta.messages.create(
    model="claude-opus-5-6",
    max_tokens=8192,
    system=SYSTEM,
    betas=["compact-2026-09-04"],
    messages=history,
)
history.append({"role": "assistant", "content": response.content})
```

Summarizing older turns reuses that method, model, system prompt and beta, raising `max_tokens` to 16000 and passing `compaction={"type": "summarize"}`. The loop demonstrates keep-tail compaction, a beta pattern that keeps recent turns verbatim.